**Q: If Claude queues the same subtask twice in one fan-out, the journal in the orchestration-mode example catches the duplicate, right?**

Don't count on it. In that Claude API example, which spreads a task over parallel subagents, the journal is a local JSON file mapping the SHA-256 of each prompt to its recorded result. It deduplicates across runs: a later run reuses what an earlier one finished. It doesn't deduplicate inside a single fan-out wave, since a result is written only after its subagent completes, and two identical prompts in flight together can both miss the lookup.

The cross-run reuse also means a rerun returns stored answers for prompts it has already seen. To start fresh, delete the journal file, located at `JOURNAL_PATH` in the Python code.